**Questions and answers: how well the support-desk eval covered `diagnostics`**

*What was changed?* In the as-tool example run of the support-desk app (Anthropic's single-agent-loop-kit repository, 2026-10-09), the session's single change was to call the `diagnostics` subagent as a tool. It was item 4 of the worklist, which the person picked over items 1 to 3, and it was scored as variant `v1` against `baseline`.

*Did the eval exercise every path through diagnostics?* At the level of chains, the production sequences of subagents, it did. The plan's check with `chain_coverage.py --exclude router` found a task for each of the nine chains. Two include diagnostics: `diagnostics` alone, covered by t09, t12 and t16, and `diagnostics -> orders -> shipping`, covered by t12.

*Why did t12 matter?* It was graded at both ends. The reply needed the error code from diagnostics and also the October 6 ETA. Shipping alone has that date, and getting it depends on the tracking id from orders surviving the handoff.

*Were the subagent's own prompt rules graded?* They were not graded directly. `diagnostics.md` treats WARN lines as informational, calls for five sentences and forbids pasted log lines, yet t09 and t12 passed whenever the reply contained E42 and the fix.

*Which situations had no task at all?* The plan named two. In one, the customer supplies the serial number on a second turn. In the other, the serial number does not exist and the tool errors.

*Did the plan propose remedies?* It described a task for each, to add if wanted. The multi-turn one, with "It's SN-VAC-3391." as turn 2, counted as heavy. The missing-device one, "My vacuum SN-VAC-0000 keeps stopping", counted as light. By agreement neither was added for this run.